Yuki, a QA engineer, recomputes results straight from a published data file and finds attempts lasting more than a minute, although the accompanying notebook sets a one-minute cap.

The file is `race.jsonl` from the Claude Cookbooks latency optimization results. Its run had no time limit, and 49 attempts went past the notebook's 60-second `TIME_LIMIT`. All 49 were on Haiku 5.5 at `high` effort. The file keeps them as they ran.

The notebook applies the limit when it reads the file, with this argument:

```python
stop=TIME_LIMIT
```

That scores each of the 49 as the notebook's `run_task()` would have left it: stopped at 60 seconds, with nothing recorded, and so wrong. To match the notebook's figures for Haiku 5.5 at `high`, Yuki needs to treat those attempts the same way instead of taking the lines as they stand.